**How can my Claude API agent ask the user a multiple-choice question in a proper dialog and wait for the reply?**

Make asking a question its own dedicated tool. Claude Code does this: it promotes question-asking to a tool so that the question can render as a modal, present options, and block the agent loop until it is answered.

The pattern works because a dedicated tool gives your harness, the code that handles Claude's tool calls, an action-specific hook with typed arguments it can render. Claude doesn't know your UX surface, so the display is the harness's job. Any action that benefits from custom UI is a good candidate for the same treatment, and rendering alone is reason enough to promote it.